Priya runs a research unit at a federal laboratory and owns its Claude for government organization. A large literature review starts next month, and she expects her team to need more money and a higher spending limit. She searches the organization admin portal for somewhere to request both.

Her request should go to her tenant administrators. In Claude for government, they arrange funding with Anthropic for the billing account, the pool that pays for one or more organizations in the tenant, and Anthropic adds the credit. Organization owners contact the tenant administrators about credits or spend caps. Priya can use the **Billing** page to see the spend caps currently set on her organization before she writes, but the tenant administrator sets those caps and they can't be changed on that page.